`boss_urgent`, named "Boss Urgent Watcher", is an example listener (an event-driven TypeScript script) in the email-agent demo from anthropics/claude-agent-sdk-demos. It is enabled and listens for `email_received`. Its handler returns early unless the sender includes "boss@company.com" and the lowercased subject includes "urgent" or "asap". A matching email produces a high-priority notification and is starred.

```typescript
export const config: ListenerConfig = {
  id: "boss_urgent",
  name: "Boss Urgent Watcher",
  enabled: true,
  event: "email_received"
};

export async function handler(email: Email, context: ListenerContext): Promise<void> {
  if (!email.from.includes("boss@company.com")) return;

  const subject = email.subject.toLowerCase();
  if (!subject.includes("urgent") && !subject.includes("asap")) return;

  await context.notify(`Urgent from boss: ${email.subject}`, {
    priority: "high"
  });

  await context.starEmail(email.messageId);
}
```